# Worked example: four Claude Code messages in one afternoon

Priya is a developer who runs Claude Code on her desktop and checks on a session from another device with Remote Control, which lets her other devices follow a session running on that desktop.

**The missing history.** On the second device she sees a notice starting `Earlier messages aren’t shown here because`. The related wording is `Remote Control doesn’t show this conversation’s earlier messages on your other devices`. Both have the same answer, so she returns to the desktop that runs the session and reads the earlier part of the conversation there.

**The agent view prompt.** Later, agent view in Claude Code shows `login required — run /login`. Before typing anything she checks whether a known Claude Code error message comes after it, since in that case she would apply that message's fix instead. Nothing follows, so she runs `/login`.

**The browser handoff.** During sign-in Claude Code prints `Couldn't start the local listener that receives the browser sign-in. Try again.` She recognizes it as an authentication error, in the same category as `Failed to start OAuth callback server` and `The browser can't return the sign-in to Claude Code automatically`. The message says to try again, and she does.

**A colleague's question.** A teammate forwards her the line `Artifacts need a claude.ai login` and asks what is broken. Priya explains that this is an authentication error as well: Artifacts require a claude.ai login, so the teammate's login is the thing to look at.